Something looks off in the logs of a furniture-assembly chatbot running on `claude-opus-5-6`. Its 6,000-token parts guide was stored for five minutes just moments ago. The next call marked that guide, plus a new 3,000-token manual after it, for hour-long storage. The developer expected a discount on the guide and saw none.

This follows from how the Claude API bills prompt caching with mixed lifetimes (TTLs). Position `A`, the token count at the last cache hit, is what gets billed as cache reads. A hit on an entry cached with a 5-minute TTL doesn't count toward `A` if a 1-hour `cache_control` block after it is a cache miss. The new manual missed, so `A` is 0. Position `B`, the last 1-hour block after `A`, sits at 9,000, and all 9,000 tokens are billed as 1-hour cache writes.